# How to run self-hosted runners and the orchestrator behind a TLS-inspecting proxy

Claude Code self-hosted environments (public beta on Team and Enterprise plans) depend on runner hosts reaching `api.anthropic.com` over HTTPS. Behind a TLS-inspecting proxy, the runner or orchestrator can receive a certificate from a certificate authority (CA) it doesn't trust until you supply the proxy's root CA.

1. **Obtain the proxy's root CA as a PEM file** and place it on the host.

2. **Set `NODE_EXTRA_CA_CERTS` in the runner's environment** to that file. An untrusted CA makes the runner exit at startup with `RegisterRunner failed:` and a TLS certificate error such as `self signed certificate in certificate chain`. Sessions inherit the variable, so there is no need to set it again for them.

3. **Set `GIT_SSL_CAINFO` as well** if clones pass through the same proxy, because Git ignores `NODE_EXTRA_CA_CERTS`.

4. **Cover the orchestrator**, if you use one for on-demand runners. Its symptom differs: it keeps retrying and logs lines that can end like this.

   ```
   poll failed: self signed certificate in certificate chain — retrying in 1s
   ```

   Put `NODE_EXTRA_CA_CERTS` in the orchestrator's environment, and also set it for the runners that your `spawn-runner` hook starts.

5. **Verify the orchestrator** by reading its `/healthz` body. The fix worked when `connected` is `true`.

6. **Verify the runner** by looking for it in the environment. Should it still be missing, confirm HTTPS reachability of `api.anthropic.com` from the host and confirm that the environment secret is current. A rejected authentication appears in the runner's log as `[runner:fatal]` with the reason.